Developers sometimes write code that glues adjacent turns together so that user and assistant entries alternate perfectly. The Claude Messages API does not need that step, since it accepts neighboring messages of one role and merges them into one turn itself. What such code does need to check is the opening entry: a history that begins with an `assistant` message breaks the rule that the first message is `user`. Both rules apply to the `messages` array of the request.

```python
messages = [
    {"role": "user", "content": "Plan a picnic."},  # first entry: user
    {"role": "assistant", "content": "For how many people?"},
    {"role": "user", "content": "Six."},
    {"role": "user", "content": "Two are children."},  # merged with "Six."
]
```